# Managing organization members through the Claude API (beta)

The beta reference for the Claude API includes five endpoints under `/v1/organizations/users` for working with the members of an organization. Two of them read, and three of them act on a member.

```
GET    /v1/organizations/users
GET    /v1/organizations/users/{user_id}
POST   /v1/organizations/users/{user_id}
DELETE /v1/organizations/users/{user_id}
POST   /v1/organizations/users/{user_id}/sign_out
```

The first read, List Users, returns the organization's members. The second, Get User, takes a user ID in the path and retrieves that one member.

On the same single-member path, the HTTP method decides what happens. A `POST` is Update User, which updates the member's organization role. A `DELETE` is Remove User, which removes the member from the organization.

Sign Out User, the fifth endpoint, leaves membership intact. It signs the member out of Claude everywhere without removing them from the organization. Its reach goes beyond the organization that makes the call: the member's sign-in sessions end and their trusted devices are removed wherever they use Claude, and that includes other organizations and individual plans.

OAuth tokens have a narrower stated scope. Sign Out User ends the OAuth tokens that were issued to the member for this organization, and as a result apps such as Claude Code must sign in again. The endpoint therefore has two scopes to keep apart: sessions and trusted devices across all of the member's use of Claude, and OAuth tokens for the organization in question.